**Why one log can mix `0x01` and `0x02` entries**

Entries in an organization's Access Transparency transparency log, a beta feature of the Claude Compliance API, may begin with different first bytes. The reason is that a leaf, the log's record of one event, is fixed once written and is never hashed again. When the log moves to a newer schema, earlier leaves stay as they are. All leaves added afterward take the newer schema until another replaces it, whether or not their events carry its optional fields. The schema marked by that first byte is the leaf version.